**Q: My Claude Managed Agents agent keeps pulling huge pages into its context. Is there a size limit I can set, and will it handle big PDFs as well?**

There is one for text. Set `max_content_tokens` on the `web_fetch` entry in the `configs` array of `agent_toolset_20260401`. It takes a positive integer and caps how much fetched text content enters the agent's context:

```json
{
  "type": "web_fetch",
  "name": "web_fetch",
  "enabled": true,
  "max_content_tokens": 50000
}
```

It won't help with the PDFs. Binary content such as a PDF is not capped by `max_content_tokens`, so don't count on the setting to shrink those fetches. The setting belongs to `web_fetch` only and isn't an option for `web_search`.